**Q: What are the basic create, read, update and delete calls for a shared space in the Zoom Team Chat API?**

Five operations cover the space itself, as listed with their operation IDs in the Team Chat reference of the partner-built Zoom plugin for Claude:

```
GET    /chat/spaces            listSharedSpaces
POST   /chat/spaces            createSpace
GET    /chat/spaces/{spaceId}  getASharedSpace
PATCH  /chat/spaces/{spaceId}  updateSharedSpaceSettings
DELETE /chat/spaces/{spaceId}  deleteSpace
```

On `/chat/spaces`, a `GET` lists shared spaces and a `POST` creates one. Once `{spaceId}` is in the path, `GET` fetches that shared space, `PATCH` updates its settings and `DELETE` deletes it. The operation IDs vary in wording: `createSpace` and `deleteSpace` omit the word "Shared" that the other three include.